**How does a Ruby client authenticate when no key appears in the code?**

It looks to its environment. A Ruby program for Claude Managed Agents can rely on an API key in `ANTHROPIC_API_KEY`, a token in `ANTHROPIC_AUTH_TOKEN`, or a profile set up by signing in with `ant auth login`. The form that behaves this way is the argument-free constructor:

```ruby
client = Anthropic::Client.new
```

Anyone choosing the CLI sign-in should know that the client does not renew it, a limitation present through at least gem 2.22.0.